**Q: The `PreToolUse` hook in my project settings stopped firing for some tool calls after I installed a Claude Code mod. Why?**

The mod may be answering those calls itself. In Claude Code, `PreToolUse` hooks from plugins and from settings files other than managed settings run after the last mod (a mod being a plugin that runs code inside Claude Code). If a mod supplies the answer to a tool call, the tool never runs, and those later hooks don't run either. Your project hook therefore fires only for calls that get past every mod. Hooks in managed settings sit elsewhere in the order: a managed `PreToolUse` hook runs before any mod's `tool.call` hook.